In Anthropic's eval-audit-and-sweep skill, the audit checklist includes the check "Prompt-cache hit rate is tracked and comparable." It applies when any arm of a comparison (one of the configurations being tested) benefits from prompt caching. In that case the eval should record cache-read tokens per trial and report the cache-hit rate per arm, and Claude should flag any comparison where those rates differ materially. The checklist explains that if one configuration gets warm-cache pricing and latency while another runs cold, their cost and time-to-first-token differences are partly an artifact of run order or cache configuration, not model quality.